A site reliability engineer named Hana keeps her container images small. When she tests the network lockdown on her Claude Code self-hosted runner image, the test stops at once with `Install ping` and checks nothing.

She is running `egress-check.sh`, the egress check script for runners behind the self-hosted Agent Proxy, which is in public beta. The script verifies that the proxy answers and that other network paths are blocked. It needs five programs, `curl`, `getent`, `openssl`, `ping`, and `timeout`, and exits with status 2 at the first one it can't find:

```bash
for c in curl getent openssl ping timeout; do command -v "$c" >/dev/null || { echo "Install $c" >&2; exit 2; }; done
```

Hana adds the `iputils-ping` package to the runner image and starts a new throwaway container from it. The example runner image also lacks `ping` and needs the same package.